**Making a skill lint its own output**

To have Claude Code run eslint on every newly scaffolded component without being asked, add a single instruction to the end of the skill that creates the component. In her July 22, 2026 article on verification loops, Delba de Oliveira gives the scaffold-component skill this final line: "After creating the component file, run eslint on it and address any errors before reporting completion." A check attached this way, as a one-line append to the producing skill's body, is what she calls an embedded verification loop.